**Common `source.application` values, and why the list is open**

In an Inference hooks request, `source.application` holds the name of the Claude product the request came from. `claude-ai`, `claude-code`, and `cowork` are common. `config-test` marks connection tests and the automatic circuit-breaker recovery checks. The field is an open string and not a closed enum, so more values may appear over time. An AI security server, which Claude Enterprise organizations run to return allow or deny verdicts, must not reject a request because the value is new to it.